A developer is filling in a configuration sheet for a real estate listing generator built on the Claude API. One row asks where the model actually does its computing. The team has decided on the United States, and she needs to know how to set that and what it does to the budget.

Data residency controls, introduced on February 5, 2026, answer the first part. They let you specify where model inference runs, using the `inference_geo` parameter. Inference is the step in which the model processes a request and generates its response.

As for cost, US-only inference is available at 1.1x pricing for models released after February 1, 2026. Claude Opus 4.6 (launched February 5, 2026) and Claude Sonnet 4.6 (launched February 17, 2026) both fall after that date, so with either one she should budget 1.1 times the regular price.